**Q: We paste a long product manual into every Claude API prompt. Does that delay the start of the reply, and will caching fix it?**

It can delay it. Time to first token, the wait until the response starts, has two parts: a floor that depends on the model, plus the time to read whatever part of the prompt isn't cached. An uncached manual lands in the second part.

Caching targets that reading time and leaves the model's floor in place. Whether you notice a difference is an open question, since the seconds saved by caching can be too few to see. Time the cached and uncached versions side by side on the same tasks before calling it an improvement.